**Placing separate values in different parts of a prompt**

A PR number, a priority and a person's name each belong in a different spot of a review prompt. In Claude Code, a slash command (a prompt saved as a Markdown file) can take `/review-pr 123 high alice` and route 123, high and alice to three separate places according to their order. The plugin-dev command-development skill's example does it with numbered placeholders:

```markdown
---
description: Review PR with priority and assignee
argument-hint: [pr-number] [priority] [assignee]
---

Review pull request #$1 with priority level $2.
After review, assign to $3 for follow-up.
```

These are the positional arguments `$1`, `$2` and `$3`.